**Why an Admin API key cannot archive a federation rule**

An administrator who holds only an Admin API key cannot archive a federation rule through the Claude API, since that credential type is not accepted for the operation. What works is an OAuth access token, and it must have the `org:admin` scope. The token can come from a workload identity federation rule, or from running:

```bash
ant auth login --scope org:admin
```

This credential requirement belongs to the Archive Federation Rule endpoint, `POST /v1/organizations/federation_rules/{federation_rule_id}/archive`.